**Preparing a home for Claude on Google Cloud**

Nnamdi runs infrastructure for an education startup. His first idea is to wire the GitHub workflow that calls Claude into the same Google Cloud project that hosts the production app, and he is unsure which services to switch on.

For Claude Code GitHub Actions on Google Cloud's Agent Platform, the trust configuration (the setup that lets Google Cloud accept the workflow's OpenID Connect token) belongs in a project dedicated to Claude Code. In that project, Nnamdi enables five APIs:

* IAM
* Resource Manager
* Service Account Credentials
* Security Token Service
* Agent Platform

Once they are enabled, he requests model access in the same project. The Workload Identity Pool and the dedicated service account come next, and the workflow selects the provider with `use_vertex: "true"` on the `anthropics/claude-code-action` step.